**Location and requirements of `prefix_mismatch_behavior`**

`prefix_mismatch_behavior` decides what the Claude API does with a thinking block that fails the prefix check, for example because `system`, `tools`, or an earlier message changed after the block was produced. Its full path is `thinking.block_binding.prefix_mismatch_behavior`, and it's a beta setting that comes with the header `thinking-binding-controls-2026-08-01`. Thinking must be on: with `"disabled"` or `"between_tools"`, sending it is a 400 error on every model.

```json
{
  "thinking": {
    "type": "adaptive",
    "block_binding": {"prefix_mismatch_behavior": "error"}
  }
}
```